`client.Beta.Agents.New()` follows a narrower retry policy than most methods in the Anthropic Go SDK, and some other create methods share it. A retry happens in exactly two situations. In the first, the Claude API answers with 429 Too Many Requests. In the second, the SDK cannot connect to the API, so the request never goes out. Either way the API has not processed the request, which means sending it again can't produce a second resource. Every other error comes back to the caller with no retry.